An illustrator who has never set up programming tools on her Mac wants to put apps on the pocket computer that she was given, and she would like to understand the download line before it runs. Her machine has no `git`, so the `/maker-setup` command of the cwc-makers plugin (anthropics/claude-plugins-official), which onboards a Cardputer-Adv, has Claude fetch the moremas/build-with-claude repo with this line, which is the same on macOS and Linux:

```
curl -L https://github.com/moremas/build-with-claude/archive/refs/heads/main.tar.gz | tar xz && mv build-with-claude-main build-with-claude
```

Here `curl` downloads the `main.tar.gz` archive and pipes it to `tar`, which unpacks it. Then `mv` renames `build-with-claude-main` to `build-with-claude`, the directory from which the onboarding script is later run. The command relies on `curl` and `tar` because, it says, they ship with macOS and Linux out of the box.